A script that accidentally puts a plugin ID like `plugin_01Hq3vX8kZcN2mB7pR4tY9wL` where a marketplace ID belongs gets `400` from the Claude Enterprise Plugins API, since the value is missing the expected prefix. A typo later in an otherwise well-formed ID gives `404` when the result matches no marketplace, and so does a real ID owned by another organization. The dividing line between the two errors is whether the `marketplace_id` begins with `marketplace_`.